**Writing the agent loop myself against the Claude API, no helper. What should the `while` condition be, and what gets appended on each pass?**

Loop on `stop_reason`. As long as it equals `"tool_use"`, Claude is waiting on tools. Each pass runs the requested tools, appends the assistant's content and then a user message holding the `tool_result` blocks, and calls the API again. With the Python SDK, where `response` comes from a first `client.messages.create()` call and `run_tool` is your own function:

```python
while response.stop_reason == "tool_use":
    tool_results = []
    for block in response.content:
        if block.type == "tool_use":
            result = run_tool(block.name, block.input)
            tool_results.append(
                {
                    "type": "tool_result",
                    "tool_use_id": block.id,
                    "content": json.dumps(result),
                }
            )

    messages.append({"role": "assistant", "content": response.content})
    messages.append({"role": "user", "content": tool_results})

    response = client.messages.create(
        model="claude-opus-5-6",
        max_tokens=1024,
        tools=tools,
        messages=messages,
    )
```

Any other `stop_reason` ends the loop, and you then read the final text block from `response.content`.